**Our Slack Enterprise Grid is already connected to Claude Tag. I tried adding one of its workspaces manually and was refused because of read-only mode. How does that workspace get set up?**

Have someone use Claude in that workspace. The first use of Claude in a Grid workspace sets the workspace up automatically, and read-only mode allows it. What the mode refuses is the route you tried: adding a workspace of a connected Grid by hand.

Brand-new connections are a different case. An organization owner can still make a new connection to a Slack workspace or an Enterprise Grid while the mode is on. Read-only mode goes with the Claude Tag API, a beta that only Claude Enterprise organizations can use.